In a Ruby invoicing app, Claude fills in invoice details by calling a tool, a function that the app defines and passes through `tools:`. The developer would like users to watch the arguments of that call being written, as a sign of progress.

The Claude API Ruby SDK supports this when streaming with `tools:`. Tool input arrives as fragments, each in an `Anthropic::Streaming::InputJsonEvent`, and the fragment is read through `partial_json`. On a new stream from `client.messages.stream`, `stream.each` yields raw events and helper events together, so the loop checks the class of each one:

```ruby
stream.each do |event|
  print(event.partial_json) if event.is_a?(Anthropic::Streaming::InputJsonEvent)
end
```

Every matching event prints the next fragment of the tool input. For creating the invoice itself, the app reads the parsed input from the `:tool_use` blocks of `stream.accumulated_message`.